**End-user attribution and key spelling in Claude Desktop**

End-user attribution was on in Claude Desktop v2.37337.1, released on 2026-10-13, until an administrator set the correctly capitalized key, `endUserAttribution`. The older spelling `enduserAttribution` had become unrecognized in that release. Deployments through the Windows registry were the exception, because registry names ignore case and the older spelling was read as the new key.